Say a Claude Managed Agents (beta) agent should route work to a summarizer and a code specialist that were created earlier. Both can be named as delegates, along with others up to a total of 20, though naming any is optional while `subagents.inline_agents` keeps its enabled default. The named set is the roster, and outside Amazon Bedrock it goes in the `subagents` member of the `multiagent_20261001` block:

```text
multiagent: {
  "type": "multiagent_20261001",
  "subagents": {"type": "enabled", "predefined_agents": [...]}
}
```